One day is the wait to plan for between submitting your findings as a file and seeing Anthropic close the matching Safety Case. A Safety Case, part of Enterprise Frontier Safeguards (beta), asks your team to investigate certain messages, and your answer can be a JSON response file in the Case bucket. A reviewer who saves that file on Tuesday morning shouldn't treat an unchanged status on Tuesday afternoon as a failure. The delay exists because Anthropic looks for new files at scheduled times, under the `review-responses/` prefix.